**Design note: where to host an MCP server that claude.ai connectors must reach**

*Goal.* Pick a host and hostname for an MCP server so that Claude can connect to it as a claude.ai connector.

*Constraints on the hostname.* Every address that the name resolves to must be globally routable. Claude rejects private ranges (`10.0.0.0/8`, `172.16.0.0/12`, `192.168.0.0/16`), the carrier-grade NAT range `100.64.0.0/10`, loopback and link-local addresses, and any answer that mixes public with non-public addresses. Connectors are also IPv4-only. Public DNS has to return an `A` record, and a name that publishes nothing but `AAAA` records is unreachable.

*Options set aside.*

- **A home machine with a dynamic DNS name.** These names often resolve to a home network behind NAT or carrier-grade NAT, which leads to "Couldn't reach the MCP server."
- **A name in internal corporate DNS.** It resolves while you are on the VPN, but it gives no routable address from the public internet.
- **An IPv6-only host.** Without an `A` record, Claude can't connect.

*Options that fit.* Any publicly routable endpoint works: a cloud host with a public IP, a public reverse proxy, or a tunnel.

*Edge protection.* If a CDN or web application firewall (WAF) sits in front of the endpoint, its rules must let Claude through. Either allowlist Anthropic's published outbound IP range, which the IP address reference page lists in its current form, or exempt the MCP and OAuth paths from blocking rules.

*Decision.* Use a cloud host with a public IPv4 address and an `A` record in public DNS, with the MCP and OAuth paths exempted at the WAF.